Two complaints land on Devin's desk about the market-research agent he maintains on the Claude API. Analysts say it forgets on Tuesday what it learned on Monday. The logs also show single long runs swelling toward the token limit. He hopes one switch fixes both.

These are separate problems with separate features. The memory tool (`memory_20250818`) solves the cross-session one: the agent writes notes to a persistent `/memories` directory that later sessions read. That addresses the forgetting between days.

Growth inside one session calls for tool-result clearing or compaction. Tool-result clearing drops old, re-fetchable tool results while keeping the record that the call happened, so anything needed again must be re-fetched. Compaction distills the conversation into a high-fidelity summary, though obscure specifics may be lost. All three have first-party API support. Devin picks memory for the Monday-to-Tuesday gap, and clearing or compaction for the swelling runs.